A data analyst has blocked out an hour to get Claude's coding tool working through his employer's Google Cloud account. Last time he set up a tool, he lost half the session hunting for missing pieces, so he wants to gather everything first.

For Claude Code with Claude on Google Cloud (Google managed), the service where Google operates the Claude models, three things should be ready:

- A Google Cloud project with billing on, along with its project ID
- The gcloud CLI, which is Google Cloud's command-line tool
- Claude Code, installed

The project ID gets used repeatedly: wherever a setup command shows `YOUR-PROJECT-ID` or `PROJECT_ID`, he replaces it with his own. If the gcloud CLI is newly installed, he signs it in with `gcloud auth login` or `gcloud init`. An Anthropic API key isn't on the list, because he signs in with Google Cloud credentials.